**Operating Ultralytics Platform from a terminal or code**

Ultralytics Platform can be driven from a terminal, from scripts or from application code. One route is the `ul cloud` CLI, which follows this pattern:

```
ul cloud RESOURCE OPERATION key=value
```

Another route is the Python SDK, whose PyPI package name is `ultralytics-platform`. In the Ultralytics YOLO plugin for Claude, the skill intended for this kind of work, with either tool, is `platform-cli`.